`Plugin archive integrity check failed` is the Claude Code error for a plugin distributed as a zip archive whose digest is wrong, and it includes `The archive was not installed.` The marketplace entry uses an `archive` source with a `sha256` pin, and the downloaded file's digest doesn't match the pin. Nothing changes in the plugin cache. There are three possible causes: the file at the URL changed after the pin was computed, the author entered the wrong digest, or the URL serves a different file than the author pinned.